**So when a commerce-agents turn hits its capped last round with `tool_choice: none`, only part of the cache misses, right?**

Right. In the reference agents of Anthropic's anthropics/commerce-agents repository, the cacheable prefix has three spans: tools, system and messages. The commerce-prompt-caching skill says the capped round's `tool_choice: none` misses the messages span only, because `tool_choice` keys that span. The system and tool spans still hit.

The turn loops also skip the rolling marker on that round. That marker is the cache breakpoint normally placed on the newest persisted message, and an entry written under `none` is one that no `auto` round reads. The logic lives in `build_request_messages` and the loops' `rolling_breakpoint=` argument.